**Q: When does the Claude Code CLI fetch my claude.ai skills? Any minimum version?**

The download happens at session start. In a terminal session where you're signed in with your claude.ai account, Claude Code downloads the skills enabled for that account in the background when the session begins. Syncing in terminal sessions requires Claude Code v2.1.273 or later, so check your version first if nothing arrives. Because the work runs in the background, a short non-interactive run can finish before a newly added skill downloads, and a later session then picks it up. Run `/skills` and look under `claude.ai sync` to see which skills have arrived.